Before approving a new add-on for his colleagues, an IT lead at a housing cooperative in Ghent wants an exact inventory of what it brings with it. The add-on is Chameleon Control, the read-only Claude plugin for Chameleon customers in the European Union.

He finds three components. First comes the Chameleon Control connector, which connects to ai.chameleon-smarthome.com. Second is a skill named `control`, which covers how to answer questions about Chameleon projects, buildings, apartments, controllers, heating zones and meters with that connector, and how to connect it. Third is a command that produces a weekly health report for one Chameleon project:

```
/project-health
```

His inventory therefore lists one connector, one skill and one command.